**Q: Why does Anthropic's `k12-lesson-differentiation` skill insist so much on prerequisites in math? I came from teaching ELA, where we mostly changed how kids accessed the material.**

The skill's math reference draws that same contrast. It says that in ELA or science, "same objective, different access" is often sufficient, while math learning is compounding. In its reasoning, a student without the prior-grade concept cannot make sense of the current one through scaffolding alone. It holds that the prerequisite gap is typically the actual obstacle, not the current-grade concept. For those reasons the reference treats prerequisites as non-negotiable in math and requires below-level scaffolds to be grounded in a named prerequisite.